The Section 10.9 template in the clinical-trial-protocol skill (Anthropic's anthropics/healthcare repository) describes electronic data capture. Claude is told to name the electronic case report form (eCRF) system, for example "Medidata Rave" or "REDCap", or to state "TBD". Sites reach the eCRF through a secure web browser under role-based access control. Deadlines are left as `[X]` placeholders with example values: data entry within 3-5 business days of a visit, and responses to data queries within 5 business days.